**Q: Where does the employment-legal plugin's worker-classification skill get its background on my company before it starts?**

It reads the plugin's configuration file, `~/.claude/plugins/config/claude-for-legal/employment-legal/CLAUDE.md`. The worker-classification skill, part of the employment-legal plugin in Anthropic's claude-for-legal repository, tells Claude to pull four things from that file: the company's jurisdictional footprint, any classification history or prior settlements noted there, the escalation table, and any house classification policy the team has recorded.

The same file supplies the output header. Claude prepends the work-product header found under `## Outputs`, and that header is not the same for everyone. It differs by the user's role, which the file records under `## Who's using this`.